**Q: I updated a Claude Code plugin and none of its dependencies came along. The output ended with something about non-essential traffic being turned off. Is the update broken?**

That's the expected result of a setting in your environment. When `CLAUDE_CODE_DISABLE_NONESSENTIAL_TRAFFIC` is set, a plugin update in Claude Code installs no dependencies. You see the `still unresolved` list of dependency names, followed by `Dependencies are not installed while non-essential traffic is turned off.`

Install the dependencies explicitly. In your shell, run this once for every name in the `still unresolved` list, filling in the marketplace each one comes from:

```shell
claude plugin install <dep>@<marketplace>
```